**In Block's big migrations, does Claude Fable make all the file edits itself?**

No. In the setup that Bradley Axen, Block's Head of AI Capabilities, described to Anthropic in October 2026, the work was split into layers. A human engineer steered. Claude Fable 5 orchestrated the work across many sessions and concentrated on higher-level design: data models, API specs and algorithms. Fable then directed up to dozens of smaller, more cost-effective models, like Opus or Sonnet, and those models carried out the individual tasks, such as making the actual file edits and running tests. Axen contrasted this with how things worked before, when humans had to coordinate the migration and models could take on only one or a few pull requests at a time.